Priya, a systems administrator at an architecture studio, likes to try a setting for a week and roll it back if people complain. She plans to treat the step that pulls staff's work-email Claude accounts into the company organization the same way.

That approach does not work for domain claiming in Claude Enterprise. Claiming routes everyone who signs in with the domain's address into the organization, and once turned on it cannot be reversed. Members' original personal accounts on the domain are also deactivated as part of it.

Priya therefore does her checking beforehand. She confirms that the domain is verified, organization creation on it is restricted, single sign-on is enforced, and provisioning is live. She also warns colleagues with personal accounts before she initiates the claim, since there is no undoing it afterward.